Luis built a spending chart per project, but many bars are labeled with meaningless identifiers, and his director can't tell which bar is which.

In the telemetry that Claude Desktop on third-party (3P) exports to a collector, `claude.project.id` (20.12914.0 or later) says nothing about the project. The readable name comes as `claude.project.name`, and only in two cases:

* **Projects that you publish with `managedProjects`**: chats and tasks always carry the name that you gave the project. Code sessions carry only the ID.
* **Projects that users create**: the name arrives only if `otlpContentCapture` includes `userPrompts`.

Luis can publish the main projects with `managedProjects` to get names on chats and tasks. Adding `userPrompts` names the user-created ones, but that category also captures user message text, conversation titles and, by default, model responses.